The User profiles page in the Claude Console, at platform.claude.com/customers/user-profiles, shows usage for the customers of Claude Platform OAuth linked billing (beta), each of whom has a user profile in your organization. Every profile is listed with **Requests**, **Tokens** and **Your spend** over the last 28 days. Clicking a profile opens its usage over the last 7, 28 or 90 days. A list of an app's linked customers also appears on that app's **Overview** tab.